Property managers use a tenant portal whose Go backend starts an agent for each code chore. The developer knows which agent to launch but still has to say where it runs and wants a readable label on each run. On Claude Platform, a Managed Agents session is started with `client.Beta.Sessions.New`, and `anthropic.BetaSessionNewParams` has a field for each need alongside `Agent`.

`EnvironmentID` takes the ID of an existing environment, one made earlier with `client.Beta.Environments.New` and beginning with `env_`. It is a plain string with no wrapper. `Title` is the label, and the Go SDK expects it inside `anthropic.String`.

```go
session, err := client.Beta.Sessions.New(ctx, anthropic.BetaSessionNewParams{
    Agent:         anthropic.BetaSessionNewParamsAgentUnion{OfString: anthropic.String(agent.ID)},
    EnvironmentID: environment.ID,
    Title:         anthropic.String("Quickstart session"),
})
if err != nil {
    panic(err)
}
```

The agent must exist before this call, and the portal can swap in its own title text.